# Why more batched Claude requests may expire

A rise in batched Claude requests expiring at the 24-hour limit can come from slower processing, since current demand and a developer's own request volume can both reduce the pace. Submission is constrained as well. Limits apply to HTTP calls made to the Batches API and to how many requests in a batch are waiting for processing; these are the Message Batches API rate limits.